**`accumulateManagedAgentsEvent`**

`accumulateManagedAgentsEvent` is an Anthropic SDK helper that folds Claude Managed Agents `event_start` / `event_delta` previews into one growing `agent.message` snapshot. The road trip planner quickstart in anthropics/claude-quickstarts runs it in the browser. Previews are speculative, so the snapshot is temporary: when the buffered event with the same id arrives, it retires the snapshot. Since the two ids match, the rendered part of the chat does not jump at the swap.